A parser for finished grading passes in Claude Managed Agents (beta) has nine top-level fields to handle: a type, three identifiers, a verdict, its written explanation, an iteration number, a nested object of four token counts, and a timestamp. They describe how the grader scored one iteration of an outcome (a rubric-graded task).

```json
{"type": "span.outcome_evaluation_end", "id": "sevt_01jkl...", "outcome_evaluation_start_id": "sevt_01def...", "outcome_id": "outc_01a...", "result": "satisfied", "explanation": "All 12 criteria met: ...", "iteration": 0, "usage": {"input_tokens": 2400, "output_tokens": 350, "cache_creation_input_tokens": 0, "cache_read_input_tokens": 1800}, "processed_at": "2026-03-25T14:03:00Z"}
```

The start identifier may be empty after an interrupt that came before evaluation began. The event with this shape is `span.outcome_evaluation_end`.